A nonprofit that works alongside a local government does not become an eligible applicant when a solicitation says "Eligible applicants are units of local government." Those words name the government, and the nonprofit partner is left out. Teaming up can sometimes solve the problem, although the result is another bid led by another organization. This literal reading of eligibility terms is the advice given in the go/no-go reference of the grant-rfp-writer skill, which belongs to Anthropic's Small Business plugin.